**Our scripts use `/v1/organizations/tunnels`. Is that still the right path?**

*A while back we automated tunnel management against the Admin API at `/v1/organizations/tunnels`. A colleague says there's a newer way. Do we have to move?*

Your colleague is right. The Claude API's Tunnels API supersedes the Admin API endpoints at `/v1/organizations/tunnels`. Its paths sit under `/v1/tunnels`, as in `POST /v1/tunnels/{tunnel_id}/reveal_token` for revealing a tunnel's connector token. The older Admin API endpoints remain available during a migration window, so your scripts have time, but that window is the period meant for moving over. Keep in mind that the Tunnels API is in research preview: it requires the `anthropic-beta: mcp-tunnels-2026-06-22` header and may change without a deprecation period.